Lab technicians at a water utility drop unrelated questions into one Slack channel all day. The facilities developer wants each question handled separately, underneath the message that asked it, without anyone having to tag Claude.

Claude Tag's `thread` reply mode does this. Claude starts a session in a thread under each new top-level message from a workspace member. In claude.ai the option reads **Start a thread session for every top-level message**. With the Claude Tag API (beta, Claude Enterprise organizations only), an Update Slack Channel request sets it:

```json
{"settings": {"reply_mode": {"type": "thread"}}}
```

Some messages don't start a session, so a thread per post isn't guaranteed. The mode might not be available to the organization. It is never available in a channel where Claude hasn't been used, in a code channel (one started from another channel), or in a channel shared with another organization or across workspaces.